**How the sender decides the recorded actor**

On Claude Platform, what sent a message determines how the beta Safety Cases API describes its sender when you read a Safety Case's flagged message. A workspace key is recorded by its `api_key_id` in an `api_actor`. A service account appears with its `service_account_id` in a `service_account_actor`. For either a personal key or a user's sign-in, the account's `user_id` and `email_address` come back in a `user_actor`:

```json
"actor": {
  "type": "user_actor",
  "user_id": "user_01JkWm4Rt7YpXc2NvBq9sZdH",
  "email_address": "user@example.com"
}
```